**A later call can start before an earlier one is approved**

Suppose two tool calls in a Claude Managed Agents session both need confirmation, and you allow the second one first. It can begin running while the first remains unanswered, and the agent can carry on with other work during that wait. This behavior of the beta product applies to a session with async tools, so a client for such a session should not assume that one pending approval halts everything.